**Moving Anthropic SDK spans from the console to an observability platform**

Once OpenTelemetry spans from the Anthropic SDK are printing to your console, the next step is getting them into an observability platform. The SDK emits spans inside your application, and your application's exporter is what sends them onward, so the exporter is the piece that changes. Remove the console exporter and substitute an OTLP exporter that points to the platform.